# How to Read Streamed Web Search Events from the Claude API

Web search is a server tool: the Claude API executes it, and the response shows a `server_tool_use` block for the call and a `web_search_tool_result` block for the outcome. In a streamed response, these blocks travel in the same server-sent events as everything else.

**1. Determine how the tool is called.** The `allowed_callers` field accepts `"direct"` for calls made by Claude itself, a code execution caller such as `"code_execution_20260120"` for calls from inside a container, or both. `web_search_20250305` defaults to `["direct"]`. `web_search_20260209` defaults to the code execution caller only, and it uses code execution internally to filter search results dynamically. The API supplies that container without a `code_execution` tool being declared, and web fetch shares it. The event pattern in step 2 describes direct calls.

**2. Accumulate the call's input.** A directly called `server_tool_use` block begins with a `content_block_start` event, and `input_json_delta` events then deliver its input. This matches the way client `tool_use` blocks stream. The assembled block looks like this:

```json
{
  "type": "server_tool_use",
  "id": "srvtoolu_01A2B3C4D5E6F7G8H9",
  "name": "web_search",
  "input": { "query": "latest quantum computing breakthroughs" }
}
```

**3. Take the result at once.** The result block is complete in its own `content_block_start` event. A handler should read it there and not wait for deltas, since none are sent.

**4. Pair call and result.** Match the result's `tool_use_id` to the call's `id`, which carries the `srvtoolu_` prefix. The application sends no `tool_result` for this call.